A scrum master wants to queue up the team's next block of work before anyone has agreed on dates, and later see how much got finished. He checks whether Canopy's design allows this. Canopy is the JIRA-like app specified in `prompts/canopy/BUILD_PLAN.md`, part of Anthropic's archived GitHub repository anthropics/riv2025-long-horizon-coding-agent-demo.

The sprint entity allows it, because `startDate` and `endDate` are both optional, as is `goal`, the sprint objective. The fields marked required are `projectId` and a `name` such as "Sprint 23". A sprint's `status` is one of three values, `future`, `active` or `completed`, defined by the `SprintStatus` enum in `common.ts`. The finished amount appears in `velocity`, a number calculated as the story points completed. Story points are the estimates attached to issues.